An integration that sends text messages through the Zoom Contact Center API uses a write-level OAuth scope, meaning a permission string whose action is `write`. According to the granular scopes reference in the partner-built Zoom plugin for Claude, which is drawn from developers.zoom.us, the scope below is the one listed for the endpoint named Send an SMS:

```
contact_center:write:sms:admin
```